**Bringing in a calendar server once the chat has started**

Ten turns into a Messages API conversation, a user asks an assistant to look at their calendar, and the calendar's remote Model Context Protocol server wasn't connected at the outset. The beta MCP connector lets the application add it mid-conversation, given two beta names on the request. One is a connector version that can pin tool lists: choose a single one of `mcp-client-2026-11-21` and `mcp-client-2026-09-15` that the platform accepts. The other, sent alongside it, is `inline-tools-2026-09-15`.